Mechanics at a bicycle workshop consult an assistant roughly every half hour. The service manual in its prompt should stay cached across those gaps, while the notes on the bike currently in the stand matter only for a few quick questions. The developer wants two lifetimes in one request.

On the Claude API, a TTL (cache lifetime) per block can be set only with explicit `cache_control` markers, since automatic prompt caching places a single breakpoint. Order is constrained: entries with the longer TTL must appear before shorter ones, so any 1-hour entry precedes all 5-minute entries.

```json
"system": [
  {"type": "text", "text": "<service manual>", "cache_control": {"type": "ephemeral", "ttl": "1h"}},
  {"type": "text", "text": "<current bike notes>", "cache_control": {"type": "ephemeral"}}
]
```

The second marker uses the 5-minute default. The 1-hour write costs 2×, which pays off when requests sharing the prefix start 5 to 60 minutes apart.